**Inspecting a tab's network traffic with the Claude browser toolset**

A list of a tab's requests, showing method, URL, status, MIME type and timing on one line each, is available through the browser toolset of the Claude Messages API. The window it covers is limited to what was recorded since the driver attached to the tab and since the previous read. An empty list therefore does not prove an absence of traffic when the tab existed before the driver attached. The action is named `read_network`; its input is `BrowserReadNetworkInput`, in which `tab_id` is optional.

```
name: "read_network"
input: BrowserReadNetworkInput
toolset_name: "browser"
```